Different teams often need different treatment for the same organization plugin: Engineering should get it automatically, Legal should be able to add it by choice, and nobody else should see it. On Claude Enterprise plans, group-level plugin access handles this by overriding the org-wide installation preference per group. Owners can configure it, as can members whose custom role includes managing the organization's libraries, on the Plugins & skills page of Organization settings.